Ninety-eight fresh pull requests from public Python projects made up the test set, and 58 of them held a total of 73 known bugs. Two kinds of judge were used: the later tests of each project decided the known bugs, and Claude models graded real bugs that fell outside the list. Results were reported as averages across runs. This was how the authors of the pull request review crew (`pr-review-crew/` in the claude-quickstarts repository) measured their crew of Claude review agents.